The phones at a plaintiff law firm ring all day, and the supervisor of the call center can't tell quickly which callers have a matter the firm can take on. Eve Legal, an AI-native platform for plaintiff-side firms that runs on Claude, addresses this first stage of client contact, known as intake. According to Anthropic's case study, Eve transcribes the calls coming into a firm's call center and scores each one. The score exists so that intake teams know immediately which cases they can genuinely help with. Eve also uses voice agents, which answer, prioritize, and sign potential clients automatically. The case study describes this as Claude working at the top of the funnel, alongside its work on documents and drafts later in a case.